**Q: What are my options for getting my claude.ai chats into Claude Desktop on 3P?**

You have two, and both are in step 1 (**Chats**) of the **Import from Claude** wizard in Claude Desktop on third-party (3P). The recommended option is to sign in to claude.ai from the wizard, which then pulls your chats and projects in directly. The other is to download your export from claude.ai yourself and choose the file in the wizard.

Either way, your administrator must have turned import on. A claude.ai Team or Enterprise workspace also needs member data export enabled by an owner. If your administrator set `allowedOrganizationUuids`, the file option is turned off, and signing in works only for a listed organization.